A systems administrator has edited text with the same modal editor for twenty years. When he writes a long request to his coding assistant, his fingers reach for familiar editing keys out of habit, and he wants the input box to respond to them.

Claude Code, the agentic coding tool from Anthropic that lives in the terminal, added Vim bindings for text input in version 0.2.34. Vim bindings let the prompt be edited with Vim's keys. They had to be enabled, and there were two routes: the `/vim` command or `/config`. The shorter one was to type this in a session:

```
/vim
```

A later release, 0.2.105, extended the feature by adding word movement keybindings for Vim.